**Q: We may switch off the Compliance API during an internal reorganization. If an Anthropic reviewer views our content in that window, is the record gone for good?**

No. With Access Transparency enabled, Anthropic goes on recording those human views as `anthropic_access` events whether the Compliance API is on or off. What you lose while it's off is the ability to read them, because the events are delivered through the Compliance API Activity Feed.

Turn the Compliance API back on and the Activity Feed returns the events recorded during the pause, so the Access Transparency record has no gap. Any job that polls the feed will be without access to those events until then.